**A plain bullet summary from Claude already looks fine to me. What do I gain by listing categories in the prompt?**

You get a summary that is easier to work with. Listing the categories is what the Claude Cookbook guide "Summarization with Claude" (August 2024) calls guided summarization: the prompt defines a framework for Claude to follow. According to the guide, the result makes it simpler to pick out a legal document's most relevant sections and to grasp what particular line items and important clauses imply.

In its sublease example, coded for `claude-sonnet-5-5`, the guided output put the 5-day grace period for late payments under important dates. Holdover rent at 2x the monthly rate, the confession of judgment provision and the jury trial waiver appeared together under notable clauses.